**Q: I'm new to the Claude Agent SDK. What actually goes in one of those matcher entries under a hook event, and do I have to set a timeout?**

Only one option is required: `hooks`, an array of callbacks (`HookCallback[]`) that run when the pattern matches. The other three are optional. `matcher` is the filter pattern, `timeout` is a time limit, and `onFailure` (`on_failure` in Python) sets what a failed callback does.

`timeout` is a number measured in seconds. You can leave it out, in which case Claude Code applies the event's default timeout, and SDK callbacks follow the defaults for `command` hooks. In this TypeScript entry, `myCallback` is a callback you define, and the limit is 10 seconds:

```typescript
hooks: {
  PreToolUse: [{ matcher: "Bash", hooks: [myCallback], timeout: 10 }]
}
```